An on-call engineer at a logistics company finds that the API has switched off the export of traces to the company's collector. He fixes the collector and wonders whether an ordinary apply will start deliveries again.

It will not. In the Anthropic Terraform provider, the `anthropic_telemetry_destination` resource describes an OpenTelemetry endpoint that receives spans. Its `state` attribute shows whether the destination receives deliveries, and it is read-only: Terraform does not change `state`. To enable a destination again after the API disables it, he should use the Console or the API.

`terraform apply -replace` also gives an enabled destination, but it carries a risk. The replacement deletes the old destination first, so export stops if the API refuses the new one.